# Glossary: tool-configuration terms in the MCP connector

The MCP connector is a beta Claude Platform feature that reaches remote Model Context Protocol (MCP) servers from the Messages API, so no separate MCP client is needed. These terms appear in its requests.

**MCPToolset.** An object with `"type": "mcp_toolset"` in the request's `tools` array. It takes over from `tool_configuration`, an object that the deprecated `mcp-client-2025-04-04` version kept inside the server definition.

**`mcp_server_name`.** The MCPToolset field that identifies the server being configured. Its value repeats the `name` of one entry in `mcp_servers`. A server declared with `"name": "example-mcp"` is therefore addressed as `"mcp_server_name": "example-mcp"`.

**`default_config`.** The baseline settings for a server's tools. Its `enabled` field succeeds the deprecated boolean `tool_configuration.enabled`, so an old value of `false` is now written `"default_config": {"enabled": false}`.

**`configs`.** An object whose keys are tool names and whose values are the settings for those individual tools, as in `"tool1": {"enabled": true}`.

**Allowlist pattern.** A `default_config` that switches tools off, combined with `configs` entries that switch chosen tools on. It succeeds the deprecated array `tool_configuration.allowed_tools`.

**`authorization_token`.** The field of an `mcp_servers` entry that carries the access token for an OAuth server. On the Messages API, the developer obtains this token and also refreshes it.

**Vault.** The Managed Agents way of supplying MCP credentials. Each session references a vault, which keeps secrets out of the agent definition.

Four of these terms meet in one `tools` entry:

```json
{
  "type": "mcp_toolset",
  "mcp_server_name": "example-mcp",
  "default_config": {
    "enabled": false
  },
  "configs": {
    "tool1": {
      "enabled": true
    }
  }
}
```